A newsroom's tools engineer can't store a secret for a photo archive because some rule blocks the host. She scripts a search through every Bundle returned to her, reads all of their entries, and finds nothing that matches.

Her error is `credential_host_restricted` (status `400`) from the Claude Tag API, which is in beta and limited to Claude Enterprise organizations. It means that a domain entry, called a network rule in the message, blocks one of the credential's hosts or its token endpoint. Domain entries belong to Bundles, the objects that also hold repositories, plugins and credentials.

The empty search has an explanation: the API doesn't list Bundles that Claude Tag manages, so an entry inside one of those escapes her script. Her next step is to look for the entry in claude.ai. If it doesn't appear there either, she asks the organization's Anthropic account team.